# Decision guide: four choices in Rakuten's adoption of Claude

An enterprise that adopts AI tools has to settle questions of scope, tooling, process and reach. Anthropic's customer case study on Rakuten shows how that company answered each one.

**Scope: one department or the whole business?**
Rakuten chose breadth. Its strategy, named "AI-nization," weaves AI throughout its entire business operations. Under it, Rakuten builds AI agents and large language models both using the best open models and from the ground up. It tracks an "AI-nization ratio" as a key metric, alongside innovation velocity and test coverage.

**Tooling: what should a coding tool be tested on?**
Rakuten's evaluation of existing AI coding tools exposed two shortcomings in most of them. They needed constant human guidance, and they could not navigate complex codebases written in multiple languages. The case study says Claude Code solved both.

**Process: retrofit or redesign?**
Rakuten redesigned its development workflows around Claude Code instead of retrofitting AI onto the processes it already had. Engineers turn to Claude Code for unit tests, API mocks, components, bug fixes and documentation. People joining a team use Claude to make sense of complex codebases and architectural decisions.

**Reach: how do business teams get access?**
On Anthropic's release of Claude Managed Agents, Rakuten shipped enterprise agents for product, sales, marketing and finance, deploying each specialist agent within a week. The agents connect to Slack and Teams, which lets employees assign tasks and receive deliverables like spreadsheets, slides and apps.